The Members page of the Claude Console (`platform.claude.com/settings/members`) is where organization members are added to Claude Platform workspaces. Click **Add to workspace**, then make three selections: the workspace, the organization member to add, and the workspace role that the member will hold there. A second click on **Add to workspace** confirms the addition.